Anthropic's Finance & Accounting plugin, from the anthropics/knowledge-work-plugins repository, carries a warning marked "Important" near the top of its README. The plugin "assists with finance and accounting workflows but does not provide financial, tax, or audit advice." The same note says that qualified financial professionals should review all outputs before they are used in financial reporting, regulatory filings or audit documentation.